The contract-review materiality threshold is one of the settings gathered by the cold-start interview of the corporate-legal plugin in Anthropic's claude-for-legal repository. It states which contracts count as material during diligence: for example all contracts, those above a dollar amount, or the top N by revenue. Two skills in the plugin use it, `/diligence-issue-extraction` and `/material-contract-schedule`. The threshold decides which contracts receive a full review and which are only triaged.